A platform engineer named Adaeze built a bundle of review tools that works fully in her terminal with Claude Code. Her colleagues in customer success want the same bundle, but they work in chat on claude.ai and in Cowork, and she assumes every piece will carry over.

It may not. Claude Code supports more plugin component types than the other Claude surfaces, chat and Cowork. A plugin is a folder of components such as skills, commands, MCP connectors, and agents, and some of these, including agents and hooks, are loaded by only some apps. Skills, by contrast, load in chat, Cowork, and Claude Code.

Before sharing, Adaeze should check each component against the apps her colleagues use and design for the narrowest one. For anything that is Claude Code-only, the Claude Code plugin authoring docs are the full reference.